`tool_choice`, the Claude API setting that can require a tool call, falls into two groups for pricing. The values `auto` (the default) and `none` share one token count for the system prompt that the API adds automatically to enable tool use, while `any` and `tool` share another. Wherever a model has both counts listed, the `any`/`tool` figure is larger. Claude Opus 4.6, for example, uses 497 tokens in the first group and 589 in the second, assuming at least one tool is provided.